`stage_listing_update` is the tool that ends the core workflow of the catalog-listings skill, part of the merchant agent in Anthropic's anthropics/commerce-agents repository. The skill instructs Claude to read the listing record, write the weak or missing content out in full, and then stage that content with this tool. Staging means proposing the change without applying it: the live listing changes only after the operator, the staff member working with the agent, approves.